**Q: Checklist request: calling the Safety Cases API through Claude Platform on AWS. What do I allow, and what do I send?**

With the Compliance API turned on (the beta Safety Cases API is part of it), work through these items:

- **Allow two sets of actions.** The calling IAM principal needs the IAM actions for Safety Cases, plus the two AWS STS actions that every caller needs.
- **Keep the grant tight.** The Safety Case actions cover every workspace, so limit who gets them.
- **Authenticate with AWS credentials.** Send the request to any region's base URL.
- **Skip `anthropic-workspace-id`.** You don't need that header here. Do send `anthropic-version` on every request.

Then list your Safety Cases. A 200 response shows that the principal can list them, even when the list is empty.